**Q: The new part is close to one we modelled before. I figured I could have rfq-to-quote just edit the old Fusion model directly. Works, yes?**

No. That case is path B of step 7, the design step in the rfq-to-quote skill of the Claude for Manufacturing plugin: open a prior part's model, apply the drawing's changes and save the result as a new document. The skill tells Claude to decline, in one line, a request to update the prior model in place, because the adapted model is always a new document. If the prior part model is unavailable, the line falls back to path C2, built from the drawing in a new document, and the chain states the reason.